**Q: My understanding is that the Vanguard connector for Claude is aimed at advisors. Is that right?**

Yes. Vanguard Advisor Tools, the connector in the Claude marketplace that brings Vanguard's model portfolio data into Claude, names advisors as its audience. The listing says the connector returns its data "so that advisors can research and compare solutions and move from analysis to implementation with conviction." That wording is the listing's own description of the intended benefit.

The material that supports this research is model portfolio data, including expense ratios, asset class, start date and portfolio characteristics, returned when there is a need to solve for a target portfolio. Although the listing mentions moving to implementation, the connector itself is read-only.